**Q: Can the PR Review Toolkit run its reviewers at the same time? What do I give up if it does?**

It can, when you request it. The `/pr-review-toolkit:review-pr` command describes two ways to launch its review agents. The sequential approach runs them one at a time, so each report is complete before the next begins. That is easier to understand and act on, and it suits interactive review. The parallel approach launches all agents simultaneously, is faster for a comprehensive review, and returns the results together. To ask for it, add `parallel` to the arguments:

```
/pr-review-toolkit:review-pr all parallel
```